Preparing to leave 0.18.0, a developer at a climbing-gym chain opens the list of extra headers that the membership agents send with model calls. It holds `x_api_key`, `x_gym_id`, and `x-gym-id`, added by different people over time.

A self-hosted Claude Managed Agents 0.20.0 server wouldn't start with that list. It reads an underscore in an `inference.headers` name as a hyphen, and it doesn't start when a name is reserved or repeated.

Two cleanups are needed here. `x_api_key` is read as `x-api-key`, which is reserved, so it has to be deleted. `x_gym_id` and `x-gym-id` differ only by `_` and `-`, so they count as the same name and only one can stay. After both edits, a single gym header remains. The changes are made before the upgrade, in the new release's files only.